When AI assistants cite someone else instead of your brand, one plugin in the Claude Marketplace describes a route to finding that out and changing it. The process begins with building buyer personas and testing their conversations with AI assistants, which reveals who receives the citations. Producing content and suggesting backlinks follow as the steps meant to alter the result. This is the workflow that Notra's marketplace listing describes.